**My MCP server has an `unlock_advanced` tool, and once a client calls it, that connection sees extra tools. Is that allowed?**

That design breaks a rule in Model Context Protocol (MCP) version 2026-07-28. A server declaring the `tools` capability MUST answer `tools/list` with the tools currently available to the requesting client, and that set MUST NOT vary per connection or as a side effect of other requests on the connection. Revealing tools to one connection because it made an earlier call does both. The set has other freedoms: it MAY be empty, and it MAY change over time. It MAY also differ according to the authorization presented on the request, since credentials count as per-request input and not as connection state.